Owners of a desktop 3D printer troubleshoot through the manufacturer's companion app, which attaches the manual to each request. The developer wants the manual reused between requests while answers keep pointing back to it, and isn't sure whether one block can do both.

It can. In the Messages API, a `search_result` block passes your content with a source and title. Citations and prompt caching are configured by two sibling fields on that block:

```json
{
  "type": "search_result",
  "source": "https://docs.company.com/guide",
  "title": "User Guide",
  "content": [{ "type": "text", "text": "..." }],
  "citations": { "enabled": true },
  "cache_control": { "type": "ephemeral" }
}
```

`cache_control` goes on the search result block itself, next to `citations`, and marks the block for reuse across requests. Prompt caching's minimum cacheable lengths and other requirements still apply. If the request includes more search results, they need citations enabled as well, since mixed citation settings cause an error.